An archived dream in Claude Managed Agents is excluded from default list responses but remains readable by ID. Dreams are research-preview jobs that produce a new, reorganized output memory store. No unarchive operation exists, so the step cannot be reversed. Archiving the dream does not touch its output memory store, which is managed separately through the Memory Stores API.